In Anthropic's corporate-legal plugin (claude-for-legal repository), the choice of where an output is written and what it contains belongs to the substantive skill producing it, which is told only which matter folder is currently active. Whether reading across matters is appropriate depends on the `Cross-matter context:` flag in the practice-level CLAUDE.md, a setting that is read and followed without any independent judgment about it. The component that reports the active folder and obeys that flag, while making neither decision, is the matter-workspace skill.